**Getting a task done where the discussion happened**

A marketing team has argued through a launch plan in a long Slack thread. Someone now has to copy the messages into a separate AI chat, ask for a list of decisions and paste the answer back for everyone.

Claude Tag removes the round trip by bringing Claude into a team's Slack workspace. A team member tags Claude in a channel or thread, and Claude carries out the task there. In this case the campaign lead tags Claude in the launch thread and asks for the decisions and open questions.

Claude Tag works from two things: the conversation itself and the tools that the team's admin has connected. The thread supplies what the summary needs. If the lead also wants figures from another tool, that depends on the admin having connected it.